# Decision guide: responding to a new leaf version in the Access Transparency log

Each event in the Access Transparency transparency log (beta, Claude Platform Compliance API) is stored as a leaf: a version byte followed by canonical JSON of that version's fields. New fields ship under a new version, and your response depends on which verifier you run.

**If you run `axt-verify`,** Anthropic's open-source verifier, compare your release with this table.

| Leaf version | Rebuilt by |
| --- | --- |
| `0x01` | All releases |
| `0x02` | `v0.2.0` and later |

- *Your release is in the last row.* It rebuilds the newest version.
- *It is not, and a suitable release exists.* Upgrade now. A release knows only the versions defined when it came out, and publication of a release that rebuilds a version means your log may adopt that version at any time.
- *It is not, and nothing suitable is published.* Upgrade as soon as one appears.

**If you are weighing a delay,** consider the cost. After the log switches, an outdated release marks all events in the new version as verification failures and exits with status `1`. An event that lacks the optional fields is no exception. Leaves in versions the release supports verify as usual. Recovery is to run a capable release on the same `--state` file, which clears the failures and continues the append-only check from the previous run's end.

**If you maintain your own verifier,** the deadline is the moment before your log begins writing the version. Two things must be in place by then: the version's fields and the rule for which entries to rebuild. For `0x02`, that means the optional `user_profile_id` field. An event carrying it as a string is rebuilt under `0x02` only, and an event without it under both versions.